Marta runs operations at a small interior design studio, and her team keeps its client work in Zoho Projects. She spends part of every morning switching between a chat with Claude and her project tracker, copying details from one to the other. She wants to know whether Claude can act on that project data itself.

The Zoho Projects plugin in the Claude marketplace is made for this. Its listing describes it as "Zoho Projects MCP for Task & Project Automation" and states its purpose in one line: "Control Zoho Projects data and task operations through MCP tools." These tools are named operations that Claude can call, such as `getAllProjects`, `createTask` and `updatePhase`. To get it, Marta opens the plugin's page at claude.com/marketplace/plugins/zoho-projects and selects "Add to Claude", which opens in a new tab.